**Declaring read-only access in oncall-kit's capability map**

Anyone reviewing an on-call setup may want a direct statement of whether its bindings, the links from capabilities such as `metrics` or `pager` to their connections, are read-only. The fictional run1-webshop example in anthropics/oncall-kit gives one line for this, with room to list exceptions, and in that example the line is "All bindings are read-only except: none." It sits at the end of `STACK.md`, after the Gaps list, under the heading "Access posture".